**`CLAUDE.md` at a Claude Code plugin's root**

A `CLAUDE.md` file at the root of a plugin is not loaded by Claude Code. Running `claude plugin validate` on such a plugin reports it with this warning:

```text
CLAUDE.md at the plugin root is not loaded as project context
```

Instructions that should ship with a plugin belong in a skill, which is a `SKILL.md` file saved in its own directory under `skills/` with a `description` that tells Claude when to use it.